**How an MCP server answers a cancellation request**

A Model Context Protocol (MCP) server that implements the Tasks Extension (SEP-2663, created 2026-04-27) and receives `tasks/cancel` has two cases to handle. If the `taskId` matches no task it knows, it SHOULD reply with a JSON-RPC error. For a task it recognizes, an acknowledgement is mandatory: the reply is an empty result, and `resultType` has to be set to `"complete"`.

```json
{
  "jsonrpc": "2.0",
  "id": 4,
  "result": {
    "resultType": "complete"
  }
}
```

The name of this type is `CancelTaskResult`, declared as `type CancelTaskResult = Result`.